A template designer wants to know what a company could do with her text once she licensed it, and whether she could later take the permission back. Section 2 of the Individual Contributor License Agreement (CLA) v2.2 for Anthropic's Claude for Financial Advisors project, titled "Grant of Copyright License," sets this out. Subject to the agreement's terms and conditions, the Contributor grants a copyright license to Anthropic and to recipients of software distributed by Anthropic. The license is perpetual, worldwide, non-exclusive, no-charge, royalty-free, and irrevocable. It permits them to reproduce, prepare derivative works of, publicly display, publicly perform, sublicense, and distribute the Contributions and such derivative works. For the designer, "irrevocable" means the grant could not be withdrawn, while "non-exclusive" means Anthropic would not be the only party able to use her text.